**Recipe: show notes for a podcast back catalog with the Claude API**

*Yields:* notes for every episode, with claims attributed to the transcript.

*Ingredients:* one transcript per episode, one long house style guide, and no deadline tighter than a background job allows.

1. **Send each transcript as a document.** The Messages API added two document types on January 23, 2025: plain text documents and custom content documents. A raw transcript fits the plain text type.

2. **Use citations.** This capability launched in the Claude API on January 23, 2025, and lets Claude provide source attribution for information, which helps an editor check the notes against what was said.

3. **Add the producer's remarks as they come.** If you append two `user` messages in a row, the request is still valid. On October 8, 2024, the Messages API began combining consecutive `user` or `assistant` messages into one message where it used to return an error. It also stopped requiring that the first input message have the `user` role.

4. **Submit the episodes together.** The Message Batches API processes large batches asynchronously. It was priced at 50 percent of the standard API cost, both at its beta launch on October 8, 2024, and when the beta header requirement ended on December 17, 2024.

5. **Cache the style guide.** Prompt caching reuses repeated prompt content, and a cache hit is a request that finds its content already cached. On January 10, 2025, Anthropic optimized caching support in the Message Batches API to improve the hit rate.